**Q: We maintain an editor that already supports MCP roots, and our designer wants to redo how people choose folders. Does the protocol require a particular UI?**

It doesn't. The Model Context Protocol (MCP) mandates no specific user interaction model for roots, the directories and files that a client exposes to servers as relevant, so any interface pattern that suits your editor is allowed. The typical approach is a workspace or project configuration interface, for example a picker where users select directories and files. That picker can be combined with automatic workspace detection based on version control systems or project files.

Before investing in a redesign, consider that Roots is deprecated as of protocol version `2026-07-28`: existing implementations SHOULD migrate to tool parameters, resource URIs, or server configuration.